**Q: I want my Agent SDK script to stand on its own and not pick up my personal settings or the project's. Is there a switch for that?**

There is: pass an empty list to `setting_sources` in `ClaudeAgentOptions`. In the Python Claude Agent SDK, `setting_sources=[]` makes the run self-contained, meaning that it loads neither user settings nor project settings.

```python
from claude_agent_sdk import ClaudeAgentOptions

opts = ClaudeAgentOptions(setting_sources=[])
```

Hand `opts` to `query()` through its `options` argument, as in `query(prompt=prompt, options=opts)`. The Claude Cookbook session browser tutorial, published March 30, 2026, set this option on its demo conversations for that reason.